One more save, after verifying your selections, is the first response to two errors in Enterprise Frontier Safeguards (in beta): a notice saying just that workspace settings failed to update, and a notice that Anthropic can't check the setup of your Amazon S3 bucket. A recurrence should go to your Anthropic account team. Before retrying, confirm that the bucket remains chosen in two places, **Safety Case and Transcript storage** and **Sealed Safety Data storage**.